**Q: If an agent doesn't name an effort level, which one does its session get on self-hosted Claude Managed Agents? This is for a model we added ourselves.**

The session gets the `effort_default` from the model's entry in `models.settings`, the file-only setting that changes the server's model catalog by model ID. Three fields work together:

- `effort_supported` says whether the model accepts an effort level.
- `effort_levels` lists the accepted levels, chosen from `low`, `medium`, `high`, `xhigh`, and `max`.
- `effort_default` is the level for a session whose agent names none, and it must be one of `effort_levels`.

With `effort_supported: true`, `effort_levels` is required on a model with no built-in levels, and `effort_default` is required on a model with no built-in default.